The chat window of a car-rental support tool stops listening after a fixed number of seconds, because its developer didn't know how to tell that the agent had finished. Long answers get cut off.

A Claude Managed Agents session reports its status on the event stream, and two events should end the reading loop. On `session.status_terminated`, always stop. On `session.status_idle`, stop unless `stop_reason.type` is `requires_action`, which means that the session has paused for a tool call. In the Python SDK's beta API, with a client pointed at a self-hosted server:

```python
with client.beta.sessions.events.stream(session_id) as stream:
    # send the user.message event here
    for event in stream:
        match event.type:
            case "session.status_idle":
                if event.stop_reason.type != "requires_action":
                    break
            case "session.status_terminated":
                break
```

Breaking on every idle event would abandon a turn that is only waiting on a tool.